An Enterprise Admin API key is what a caller sends to the Claude Tag credential endpoints, the requests that add, list, fetch, update and delete a Bundle's credentials. The key goes along with the Claude Tag API headers. Because the Claude Tag API is in beta, it has a beta header value, `experimental-claude-tag-2026-10-21`. Availability is limited as well: only Claude Enterprise organizations can use the API.